**Preloading a tool result into a new session does not work**

A developer who already holds a tool's output might want to hand it to a fresh Claude Managed Agents session (beta, `managed-agents-2026-04-01`) as a tool-result event at creation. None of the tool-result kinds are accepted at that point, and neither is `system.message`. Because the opening list is validated all-or-nothing, including such an event fails the valid ones alongside it. The restriction belongs to CreateSession's `initial_events`, which takes `user.message` and `user.define_outcome` only:

```json
"initial_events": [
  { "type": "user.message", "content": [{ "type": "text", "text": "Check the test report." }] }
]
```